Slash commands in Claude Code run only when you explicitly type them. Skills, which are reusable instruction folders defined in `SKILL.md` files, have no such requirement. Claude applies a skill automatically once it recognizes the situation the skill is meant for, so asking for a PR review is enough to bring in a matching review skill.